What Claude can reach in a firm's Clio data is limited by the permissions the user holds in Clio. The matters and firm data themselves are said to remain in Clio, with the words "Your matters and firm data stay securely governed in Clio." Both claims come from the Claude marketplace listing for the Clio plugin.